Suppose Claude Code's Search tool or `@file` mentions fail on a Mac, an Ubuntu or Debian machine, or an Arch system, and you want Claude Code to rely on a system search binary rather than its bundled one. On Arch the command is `pacman -S ripgrep`. Ubuntu and Debian use `sudo apt install ripgrep`, while macOS uses `brew install ripgrep`. Each command installs the platform's `ripgrep` package, and you then select it in Claude Code by setting `USE_BUILTIN_RIPGREP` to `0`.